**Numbers, please: the upside and downside of the Haiku coding block**

*I need figures for a design review. Claude Haiku 4.5 executor, advisor tool, alternative coding prompt. Gain? Loss?*

Anthropic measured both against the built-in default guidance of the advisor tool (beta on the Claude API), which lets an executor model consult a stronger advisor model. On an internal coding benchmark, Haiku pass rates rose by roughly 7.5 percentage points. On an internal browse-comprehension benchmark (n = 1,266), accuracy fell by roughly 4 percentage points.

Footnote the figures in your review: each came from a close variant of the block, not the exact published text. For the coding result, the clause in the block's Hard rule saying that read-only commands such as `ls` and `grep` aren't state-changing was added after measurement.